**Finding out who changed the blocked labels**

At a game studio on Claude Enterprise, a designer reports that Claude now refuses a document it read last week. Mei, the administrator, suspects that someone edited the list of blocked labels, and she also wants a count of the refusals.

The logs answer the first question only. For Enterprise organizations using the Microsoft 365 connector, connecting or disconnecting a Microsoft Entra tenant and changing blocked labels are recorded in the organization's audit logs. Mei can look there for the label change.

Content that label blocking refuses isn't recorded as a separate event in Claude's audit logs, so she won't find one entry per refused document. An absence of such entries doesn't show that nothing was blocked.